Round one of prompt tuning is scheduled for Monday at a beekeeping-supplies shop whose advice bot runs on Claude. The developer has an eval that prints a score but no idea whether to trust it. The `/claude-api hillclimb` workflow, which improves an app round by round against a fixed eval, requires certain checks to pass before round 1. Five of them test the measurement itself:

1. The eval's noise is small enough to detect the intended win.
2. Any memory store, tool or file that the score depends on works end-to-end.
3. The headline number matches a recomputation from the raw per-case results in `results.jsonl`.
4. Grading of the baseline failures is fair, and the expected values are correct.
5. A response's `model` field confirms which model served the requests, and request retries back off with jitter and are counted.

These five belong to the must-pass subset, not the full eval audit.